Restoring write access to the macOS login Keychain for Claude Code means unlocking it and, if that is not enough, resyncing its password. The resync happens in Keychain Access: pick the `login` keychain and use Edit > Change Password for Keychain "login" to match your account password. After either step, `claude doctor` confirms success by no longer listing its Keychain warning. The unlock comes first, asks for your Keychain password, and uses this command:

```bash
security unlock-keychain ~/Library/Keychains/login.keychain-db
```